**Q: The Zoom MCP server gives me several retrieval tools and I keep mixing them up. How do I pick?**

Start from what the user needs. The zoom-mcp skill in the partner-built Zoom plugin matches four needs to tools:

- **Search by topic or what was discussed:** `search_meetings`, followed by `get_meeting_assets`.
- **Inspect all meeting-linked assets:** `get_meeting_assets`.
- **List recordings by user or date:** `recordings_list`.
- **Fetch recording-oriented resources for a specific meeting:** `get_recording_resource`.

Only the topic search is mapped to two calls in sequence, and the other three needs each point to a single tool. For example, "what did we say about the Q4 budget?" starts with `search_meetings`, while "show my recordings from last week" goes to `recordings_list`.